More than 450 features and 6,000 major code changes is the delivery total reported for the period since February in Anthropic's customer case study about a trading and investing company's 2026 work with Claude. The company is etoro, which in that year used Claude for most of its mobile app rebuild and its new desktop platform, etoro Edge, and then for its internal agents and brand.